A six-module path on Claude Academy takes builders from basic concepts to a final quiz. It opens with 2 lessons under "Introduction and AI Fluency framework" and 1 lesson on "How AI works." The middle consists of "The 4D framework for builders" and "Discernment for builders," each with 2 lessons. "Tying it all together" follows with 1 lesson, and "Wrapping up" closes with 2 lessons. This is the structure of the AI Fluency for Builders course.